**Briefing: what Anthropic's reference architectures offer financial institutions**

**Subject.** This briefing covers the reference architectures in Anthropic's financial services guide to building autonomous AI agents. They appear in Chapter 05, "Architecture patterns and agentic system design".

**Audience.** The chapter addresses financial institutions that are implementing Claude in Bedrock.

**What a reference architecture is.** The guide treats its architectures as blueprints for deploying AI agents powered by Claude. It describes several proven architecture patterns rather than one design for every institution, because each pattern is meant for different organizational needs and a different level of maturity. The range runs from a simple proof-of-concept implementation up to an enterprise-wide AI ecosystem.

**Qualities claimed.** According to the guide, the blueprints let institutions deploy agents with three qualities. The agents are secure, they are scalable, and they are seamlessly integrated with the technology landscape that the institution already has. The guide applies this claim both to institutions that begin with focused single-agent deployments and to those scaling to sophisticated multi-agent ecosystems.

**Where a focused deployment fits.** For the single-agent deployment model, the guide names three situations in which to use it: investment research support, compliance checking and customer inquiry handling. An institution with a need in one of these areas has a case that the guide matches to a single agent.

**Further detail.** The chapter directs readers elsewhere, through a link, for the full implementation details for Claude in Bedrock.